**Q: Can Specter in Claude surface startups that haven't announced themselves yet?**

Specter says it can help with that. According to its listing in the Claude marketplace, the Specter plugin helps users spot founders building in stealth, meaning founders working on a company before making it public. The same sentence of the listing names two other things to spot: fast-growing companies and emerging investor interest. These are Specter's own claims about the plugin, which works from Specter's proprietary data and live signals. Two of the listed tools carry investor interest in their names, `get_company_investor_interest_signals` and `get_investor_interest_signals`.